`user.interrupt` needs something to stop, so against a Claude Managed Agents (beta) session that is already `idle` it is normally a no-op. A single case differs. If the session runs on a self-hosted environment and its worker failed the work item it had claimed, the interrupt re-queues that work so that the next worker claim can take it.